# Code review: a manifest headed for the Claude plugin directory

This draft of `.claude-plugin/plugin.json`, the plugin's manifest, is about to go through **Validate** in the developer portal. The server entries are left empty for brevity.

```json
{
  "name": "Tidewatch-Logs",
  "displayName": "Tidewatch Logs",
  "author": { "name": "Tidewatch" },
  "experimental": {
    "mcpServers": {}
  }
}
```

**Blocking: `mcpServers` is nested in `experimental`.** Keys that declare components, `hooks` and `mcpServers` among them, have to stay out of the `experimental` object. They must also be spelled exactly as in the plugins reference, so a variant such as `mcpservers` would block too. Move the key out before validating.

**Check before adding paths.** When components are added, each component path in the manifest must point inside the plugin folder, the folder that contains `.claude-plugin/plugin.json`. A path such as `../shared` blocks with **Path climbs out of the plugin**. The server's command is held to the same boundary: a path there, or in a script, that escapes with `..` blocks with **Command reaches above the plugin folder**.

**Check the display strings.** Validation blocks unless `displayName` and `author.name` are written in one writing system, free of look-alike letters and invisible characters. Both values look fine here, but retype them if they were pasted from elsewhere.

**Warning: uppercase letters in `name`.** The expected form is up to 64 lowercase letters, digits, and hyphens, beginning and ending with a letter or digit. Uppercase only warns, whereas a non-ASCII character would block with **Non-ASCII identifier**. Change it to `tidewatch-logs` now, since the name should be settled before submission.

**Warning: missing fields.** `description` and `version` aren't set. Omitting `description`, `author`, or `version` doesn't prevent submission. Add both, and raise `version` with each release.